Generate memory from chats is the toggle that turns Claude's memory on for an account, letting Claude carry context from chats into new conversations. It is located in Settings > Your Claude, or in Settings > Memory in the older Settings layout. Clicking the toggle to disable memory presents two options: Pause memory, which keeps existing memory without using it, and Reset memory, which permanently deletes it.